Two refusals in a row don't necessarily end the recovery of a Claude API request, because the refused retry can come back with a fresh token for another attempt. What a token is worth depends on its origin. When partial output is its only basis, its use is to let the retry pick up the response, and no credit is applied. The token in both cases is the fallback credit token, part of a beta feature.